**All models support citations, so is ZDR unrestricted too?**

*I read that Claude's citations run on every model, and also that the feature is ZDR eligible. Can I combine those and say every model gets zero data retention with citations, no conditions?*

That conclusion goes too far. Citations, the feature that returns the document passages supporting Claude's claims, are available on every model. Separately, the feature is eligible for zero data retention (ZDR) on the Messages API endpoint `/v1/messages`. The ZDR eligibility carries an exception, though: restrictions apply to Covered Models. Model availability and data handling are two distinct statuses, and the first does not cancel the exception in the second. An accurate summary reads: citations are ZDR eligible on `/v1/messages`, with restrictions for Covered Models.